A developer of a legal-citation checker wants help comparing one Claude API request with the next while investigating prompt caching. Cache diagnostics (`/v1/messages` with `diagnostics`) suits the task, but its zero data retention (ZDR) eligibility reads "Yes (qualified)" rather than a plain "Yes," and the company has a Legacy ZDR arrangement.

Features marked "Yes (qualified)" can be used under Legacy ZDR. The qualifier means that they retain a minimal, documented set of technical data, not your prompts or Claude's outputs. Cache diagnostics briefly keeps a fingerprint of cryptographic hashes and token-count estimates so that it can be compared against the next request.

Structured outputs carries the same label, because only the JSON schema is cached, for up to 24 hours since last use. The label concerns ZDR alone: cache diagnostics is not HIPAA eligible.